**Q: Given a string like `claude-opus-4-5-20251101`, how do I work out which Claude rate limits apply to it?**

List your limits with the Rate Limits API (part of the Claude Admin API) and search the `models` field. On `model_group` entries, `models` lists every model ID and alias that counts against that group's limits. For other group types it is `null`, so guard for that. In the Python SDK:

```python
client = anthropic.Anthropic()

for entry in client.organization.rate_limits.list():
    if entry.models and "claude-opus-4-5-20251101" in entry.models:
        for limit in entry.limits:
            print(f"{limit.type}: {limit.value}")
```

Don't guess from the group's `display_name`, since an entry can cover models its label doesn't name.